A developer is writing the architecture notes for a bike-rental company's maintenance bot, which lets Claude ask for shell commands on a server. Two rows of the template are still blank: where the commands run, and how the feature is classified for data handling.

The feature is the Claude bash tool, and it is client-side. Commands execute in the developer's own environment, and the application returns their output to Claude in a `tool_result` block. On Claude Platform the tool is eligible for zero data retention, though restrictions apply to the models designated as Covered Models. It is also eligible for HIPAA readiness. Both statuses apply to the `/v1/messages` endpoint when it is used with the `bash` tool.

Her notes can add one related practice: since command output is sent to Claude, the application should redact credentials and other secrets from it first.